Two event types can be requested as previews on a Claude Managed Agents stream: `agent.message` and `agent.thinking`. A developer opts in by repeating the `event_deltas[]` query parameter once per type, on either the session-level stream or a session thread stream, as part of the Managed Agents beta. Asking for any other event type, `user.message` for example, gets the request rejected with a 400 error naming `event_deltas`.